The deal-debrief agent is part of the Commercial Legal plugin in the Claude marketplace. It surfaces recently signed agreements that contain playbook deviations, meaning departures from the team's playbook positions, and prompts the attorney to log the context while memory is fresh. By default, deal-debrief runs weekly, on Monday morning.